A build pipeline is software, so its calls to Claude can be made under an identity that belongs to no human. Claude Platform provides this with the service account, a named member of your organization's identities that isn't a person. Code takes on a service account's identity when it authenticates through Workload Identity Federation, which requires an identity provider, and the access it receives is limited to a single workspace.